**Acceptance checklist for a custom Managed Agents worker**

Use this list before releasing a self-hosted worker that calls the Environments Work endpoints of Claude Managed Agents directly. The feature is in beta on the Claude API and on Claude Platform on AWS, under the header `managed-agents-2026-04-01`.

**Is a custom worker justified?** One of these should apply:

- [ ] You want more control than the `ant` CLI worker or the Python, TypeScript, and Go SDK workers offer.
- [ ] You use Claude Models on Google Cloud (Anthropic managed). In that case, implement your own worker instead of running the CLI or SDK worker.

**Does it do what the SDK workers do?** A work item is a unit of work that the worker claims from the queue. Confirm that the worker:

- [ ] acknowledges every work item;
- [ ] sends heartbeats;
- [ ] downloads the agent's skills;
- [ ] runs only those tool calls that the session's permission policy allows;
- [ ] returns every result as a `user.tool_result` or `user.custom_tool_result` event;
- [ ] stops the item at the end.

**Has it been compared with a reference implementation?** The six duties above are not the complete set, so ticking them all does not prove that the worker matches the SDK workers. Read the worker source in whichever SDK repository is closest to your language:

| SDK | Repository | Directory |
| --- | --- | --- |
| Python | anthropic-sdk-python | `src/anthropic/lib/environments` |
| TypeScript | anthropic-sdk-typescript | `src/lib/environments` |
| Go | anthropic-sdk-go | `lib/environments` |

- [ ] A reviewer has read one of these directories and noted any behavior that the custom worker is missing.